**Do CLAUDE.md files in subfolders behave like the root one if I edit them during a Claude Code session? What about path-scoped rules?**

They differ in timing. The project-root CLAUDE.md is read at session start, whereas nested CLAUDE.md files in subdirectories and rules with `paths:` frontmatter are loaded later, on demand. What your edit does depends on whether that load has happened. If you change the file before Claude Code loads it, your change takes effect. Once it has loaded, its text is part of the conversation history, and editing the file mid-session won't retroactively alter what's already there.